**A startup prompt that lists variable names**

Mateo, a data engineer, starts Claude Code with an API key and meets a dialog asking him to accept `OTEL_EXPORTER_OTLP_ENDPOINT`, which he never configured.

His administrator delivered it through server-managed settings, the configuration that Claude for Teams and Enterprise organizations push from Anthropic's servers. In sessions where Claude Code asks for approval, including those that fetch settings with an API key, `CLAUDE_CODE_OAUTH_TOKEN` or a Claude apps gateway sign-in, it prompts at any non-empty value for:

* a proxy or base-URL variable
* `OTEL_EXPORTER_OTLP_ENDPOINT`
* `CLAUDE_CODE_DISABLE_1M_CONTEXT`

The security approval dialog names each variable needing approval, so Mateo can see exactly what the policy wants to set. He can check those names with his administrator before answering. If he rejects the settings, Claude Code exits.